On some managed computers, Claude Desktop members can't install anything from the extension directory, not even the desktop extensions their own organization uploaded, and their directory-installed extensions no longer receive updates. They remain able to install an `.mcpb` file, the package for a local MCP server, as long as the organization's allowlist of extensions is off. This is the result of a device key, a per-computer setting from a device management tool: `isDesktopExtensionDirectoryEnabled` set to `false`.